For `import ClaudeForFoundationModels` to accompany `import FoundationModels` at the top of a Swift file, two things come earlier. The project needs the repository as a dependency, either through Xcode's **File** > **Add Package Dependencies…** menu item, where you type the URL, or through this entry in the `dependencies` array of `Package.swift`:

```swift
.package(url: "https://github.com/anthropics/ClaudeForFoundationModels.git", from: "0.1.0")
```

The target must also name `ClaudeForFoundationModels` in its own dependencies. With both imports written, installation of Claude for Foundation Models, the beta package for using Claude in Apple's framework, is complete.